**Questions a shop owner might ask about the Eno.vn plugin**

*What is it for?*
The plugin lets a seller run a shop on eno.vn, a marketplace in Vietnam, from Claude Code. It appears in the Claude plugin marketplace under the name Eno.vn.

*Which part handles selling?*
That is the sell-on-eno skill, one of three skills in the plugin. It lists and manages what a shop offers on eno.vn.

*Does it cover only physical goods?*
No. Items are one of four kinds of listing that sell-on-eno handles. The others are rentals, services and jobs.

*What can be done with a listing?*
The skill creates listings that go live, fixes refusals and marks items as sold. The plugin's general description also names editing listings alongside posting them.

*Can a whole catalogue be brought in?*
Yes. The sell-on-eno skill can import a catalogue or sync one.

*How does a seller see results?*
Views and leads can be read through sell-on-eno. The plugin's overall description adds ad results to the figures that a user can read.

*Is there anything for integrations?*
Managing webhooks, the automatic notifications sent from one system to another, is among the plugin's listed abilities.

*What does access require?*
The seller signs in with an eno.vn account and needs no API key. The plugin works through eno.vn's hosted MCP (Model Context Protocol) server.

*Is the plugin only for sellers?*
No. It also finds listings to buy or rent on eno.vn, so it can be used for shopping as well as selling.